Uploading and downloading files with the Anthropic C# SDK (12.41.0 or later, no beta header) involves two names. The operations of the Claude Files API hang off the `Files` property of an `AnthropicClient`, so they are written as `client.Files.Upload` and `client.Files.Download`. The related types, `FileUploadParams` and `FileMetadata` among them, come in with the directive `using Anthropic.Models.Files;`.